**Briefing: Purview sensitivity label blocking in Claude (public beta, November 18, 2026)**

*What was announced.* On November 18, 2026, Anthropic announced a public beta for Claude Enterprise plans that connects Claude to Microsoft Purview sensitivity labels, the labels that Microsoft 365 files and email can carry. An organization picks the labels it wants blocked, and Claude won't read the content of Microsoft 365 files and email that carry them. Anthropic describes the block as working on a best-effort basis.

*Who can use it.* At the time of the announcement, the beta was rolling out gradually on Enterprise plans, so some organizations would receive it later than others. Some organizations can't use it at all, and those with HIPAA-ready configurations are among them.

*How it is turned on.* The setting belongs to an Owner of the Claude organization. In claude.ai, the Owner goes to Organization settings > Data and privacy > Blocked sensitivity labels, connects a Microsoft tenant, and adds labels. Whoever makes the connection needs one of the Microsoft admin roles named in the Help Center article.

*What it depends on.* The block relies on the labels that Microsoft and the document report. A file or email that has no label, or has the wrong one, may not be blocked. Anthropic positions the feature as a supplement to an organization's own data protection controls and states that it does not replace them.